**403 `permission_error`: endpoint doesn't take a customer's access token**

A 403 `permission_error` with no error code can mean that a customer's access token went to a Claude API endpoint that doesn't take it. In Claude Platform linked billing (beta), that token is the OAuth credential your app holds for a linked customer, and Message Batches is one endpoint that refuses it. Send the request as your app's operator service account instead.